**An agent that thinks across tool calls**

An agent that thinks across tool calls is a Claude API application that pairs tool use with thinking, Claude's ability to reason through a problem before answering. Such an agent reasons between one tool call and the next, and it keeps its reasoning from turn to turn. A small inventory agent is one example. Kept reasoning has a price: thinking blocks from earlier turns that remain in the context are billed as input tokens, and which blocks remain depends on the model. Prompt caching bills earlier turns, thinking included, at the cache read rate.